**Could someone show a complete Python script, imports included, that downloads a picture and sends it inline to Claude?**

This one needs three imports: `httpx2` fetches the file, `base64` encodes it, and `anthropic` calls the Claude Messages API. The line that builds `image_data` downloads the bytes, base64-encodes them, and decodes the result to a UTF-8 string. That string becomes the `data` of the image block's `base64` source.

```python
import anthropic
import base64
import httpx2

image_url = "https://platform.claude.com/docs/images/vision-example.jpg"
image_data = base64.standard_b64encode(httpx2.get(image_url).content).decode("utf-8")

message = anthropic.Anthropic().messages.create(
    model="claude-opus-5-6",
    max_tokens=1024,
    messages=[
        {
            "role": "user",
            "content": [
                {
                    "type": "image",
                    "source": {
                        "type": "base64",
                        "media_type": "image/jpeg",
                        "data": image_data,
                    },
                },
                {"type": "text", "text": "What is in the above image?"},
            ],
        }
    ],
)
print(next(block.text for block in message.content if block.type == "text"))
```